**I assumed the liability limits in Anthropic's consumer terms protect only Anthropic itself, not the companies it works with. Am I right?**

That assumption doesn't match the Consumer Terms of Service as updated on April 15, 2024. In that update, Anthropic clarified that its Providers are intended third-party beneficiaries of specified disclaimers and limitations of liability. "Providers" is a defined term, and the same update revised it to include Anthropic's affiliates, licensors, distributors, and service providers.

Pay attention to the word "specified." Anthropic's clarification referred to particular disclaimers and limitations of liability, and it should not be read as covering every clause in the agreement. To see which provisions extend to Providers, check the full updated Terms of Service, which Anthropic encouraged users to read.